Preparation for a database restore in self-hosted Claude Managed Agents covers more than the backup file. Have the old release's archive and settings ready, and turn off idle cleanup if that isn't done yet. Make sure the disk can hold two databases, because the current one stays until you delete it. A deployment on Kubernetes also needs a database administrator login, which is used to create, rename, and delete databases.